**Finding out why a Claude Agent SDK run failed**

To learn the reason a `query()` run failed in the Claude Agent SDK, inspect the result message while you are still iterating over messages. The value to look at is its `subtype`, with `error_during_execution` being one example. A single-shot call raises once the error result has been yielded, so the check belongs in the loop. In Python the result message is a `ResultMessage`:

```python
import asyncio
from claude_agent_sdk import query, ClaudeAgentOptions, ResultMessage


async def main():
    try:
        async for message in query(
            prompt="Find and run the appropriate database query",
            options=ClaudeAgentOptions(),
        ):
            if isinstance(message, ResultMessage):
                print(message.subtype)
    except Exception as error:
        print(f"Session ended with an error: {error}")


asyncio.run(main())
```